**`env`**

`env` is the Claude Code setting that sets environment variables for every session and its subprocesses. The variables reach the processes a session starts as well as the session itself. With a scope of `Any file`, the key can be written in `~/.claude/settings.json`, `.claude/settings.json`, `.claude/settings.local.json`, or the managed settings an organization deploys.